**Linking runner sessions to a token held by the Agent Proxy**

Once a bearer token is stored with the self-hosted Agent Proxy, claude.ai needs a credential that points at it. Start from a bundle that applies to your runners' sessions, found under **Organization settings > Claude Tag** at https://claude.ai/admin-settings/claude-tag. In its **What's in it** area, **Add** leads to **Connector** and then to the custom option. On the form, pick **Bearer** for **Credential type** and confirm that **Use secret references from your self-hosted agent proxy** is checked. The item you're adding to the Claude Tag bundle is a **Custom connector**.